Splitting an interaction into `send()` and `stream()`, rather than driving it through one `query()` generator, is the approach of the Claude Agent SDK's V2 Session API (`unstable_v2_*`). Developers who want to see that approach in code, along with ways to hold multi-turn conversations and persist sessions, can open Anthropic's Hello World V2 demo in `anthropics/claude-agent-sdk-demos`. It is sample code for local development and should not be deployed to production or run at scale.